**Want to trial a different model against our production agent for one test run in Claude Managed Agents. Clone the agent?**

Cloning isn't necessary. The `model`, `system` and `tools` settings live on the agent object, but a session can override them. Start your test session against the existing agent's ID and override `model` on that session.

The override applies to that single session and nothing else, so other sessions that reference the same agent keep using the model defined on the agent object. The same mechanism covers an experimental system prompt or a different set of tools. You still need the agent to exist first, since every session references a pre-created agent by ID.